**Deciding whether a group edit belongs in your code or in the identity provider**

Before a script renames a Claude Enterprise group or drops someone from it, find out who owns that group. Where the identity provider provisioned it, the provider controls the name and the member list, and the Admin API has no power over either one; the change has to be made on the provider's side. You can recognize these groups by the field `source_type: "scim"`.